**We poll for self-hosted managed-agents work with our own loop over `environments.WorkPoller` in the Anthropic Go SDK. How do we hand an item to the worker, including one that another process had started?**

Turn `AutoStop` off when you iterate `environments.WorkPoller` yourself, and pass each item to the worker created by `environments.NewEnvironmentWorker`:

```go
worker.HandleItem(ctx, environments.HandleItemOptions{
	WorkID:         work.ID,
	EnvironmentID:  work.EnvironmentID,
	SessionID:      work.Data.ID,
	EnvironmentKey: environmentKey,
	WorkSecret:     work.Secret,
})
```

The session ID comes from `work.Data.ID`, while `work.ID` is the work ID.

A takeover needs one more field. If another process already sent heartbeats for the item, pass the last `last_heartbeat` value that process got as `ExpectedLastHeartbeat`.